Rafael processes satellite tiles with Claude on a Windows workstation, and the isolated environment where the code runs is filling up with intermediate results. He wants to give it more storage.

On a Windows PC, Claude Science runs code by default in a virtual machine, and with Claude desktop app version 19.39161 or later its disk size can be chosen. Rafael opens a chat that uses his computer, selects **Compute** (the computer icon at the top right), and selects his PC under **Remote compute**. Alongside **Memory limit** and **Processor limit**, he can set a **Disk size** of up to 100 GB.

The choice goes one way: he can't shrink the disk afterward, so he should decide on the size carefully. For needs beyond these limits, he can connect a server, lab machine, or cluster.